**Keeping parallel iOS test sessions on separate devices**

To have two parallel sessions test on separate simulated iPhones, write a different device name into each session's prompt. One prompt might ask for iPhone 17 while the other asks for iPhone 17 Pro. Distinct names matter because Claude doesn't steer around a busy device that you requested explicitly: if some other session is on the simulator you named, Claude uses it anyway. This is how named simulators behave in the iOS Simulator pane, the public beta feature of Claude Code Desktop on macOS.